An incident commander reviews months of good grades for Claude's diagnoses and asks whether they show that her responders still question what gets posted before acting.

They do not. The replay evaluation in Anthropic's On-Call Kit grades playbooks by re-running resolved incidents, and `eval/replay.md` states plainly that it does not measure whether the humans still cross-examine. If diagnoses start being accepted without pushback, the document calls that "a team-culture regression no replay score will catch."

Its advice is to watch for the change in the threads. For the commander, that means reading the incident conversations themselves to see whether people challenge Claude's diagnoses. The kit also defines a separate weekly number, the rubber-stamp fraction, which counts diagnoses acted on with no recorded verification step and is trended in the weekly handoff.